"Do we have to rewrite all of this?" asks the lead of a team whose support-ticket summarizer runs its tools on company machines, connected to Anthropic's hosted Managed Agents service. The company now has a self-hosted Claude Managed Agents server.

No rewrite is needed. Workers, the processes that run an agent's tools, can serve the new server instead. The process that polls for work gets the three values that `cma-server-admin bootstrap` printed:

```bash
export ANTHROPIC_BASE_URL='http://127.0.0.1:8400'
export ANTHROPIC_ENVIRONMENT_ID='env_...'
export ANTHROPIC_ENVIRONMENT_KEY='sk-ant-oat01-...'
```

The address is whatever was passed as `-base-url`. The team also starts the poller with `histchars`, `HISTFILE`, and `INPUTRC` set. It then applies the production changes: one container per session, the work item's secret in place of the environment key, and a server address the container can reach. Finally, each session's image is checked for the required packages, shell settings, and two startup scripts.